**Questions and answers on the SignWell plugin's template and file tools**

*What is the SignWell plugin?*
It is an entry in the Claude marketplace on claude.com. Its listing describes it as a "Model Context Protocol server that orchestrates SignWell's e-signature workflows" and says that it covers creating, sending, tracking, and managing both documents and templates. Model Context Protocol is abbreviated MCP.

*Which tools concern templates?*
The SignWell MCP server has six, listed in this order: `template_create`, `template_update`, `template_get`, `template_list`, `template_delete`, and `template_create_document`.

*Why do two template tools start with `template_create`?*
They are separate tools. One is named `template_create`, and the other adds a final word to become `template_create_document`. The first opens the template group in the tool list and the second closes it.

*Which template tool names refer to changing or removing something?*
Those are `template_update` and `template_delete`. The two names built on "get" and "list" are `template_get` and `template_list`.

*Does every SignWell tool name begin with `document_` or `template_`?*
No. Two tools use the `file_` prefix instead: `file_store` and `file_validate_text_tags`. These are the SignWell MCP server's only file tools, so the file group is a third the size of the template group.